**The exchange response as a test of an Okta setup**

The exchange response shows whether Workload Identity Federation between Okta and the Claude API is working. The exchange is the step where a workload trades its Okta JWT for a short-lived Anthropic token. On success, the response has an `access_token` that starts with `sk-ant-oat01-` and an `expires_in` value counted in seconds. A failed exchange can return an opaque `401` `authentication_error` whose message is `Authentication failed`.